**Q: What can an app do with Zoom's `device:write:admin` scope?**

It can view and manage devices. The Zoom plugin for Claude (anthropics/knowledge-work-plugins) describes this classic OAuth scope as "View and manage device" and associates ten APIs with it. Viewing is handled by List devices and Get device detail. Add new device, Change device and Delete device cover creation, edits and removal. Assignment goes through "Assign a device to a user or commonarea", Assign a device to a group and Change device association. The last two APIs concern ZPA devices: Upgrade ZPA firmware or app, and "Delete ZPA device by vendor and mac address".